**Q: I assumed Juno's plan was one general-purpose app with the same screens for every chronic illness. Is that the direction?**

It's going the other way. Juno, the Claude-based health assistant for people with chronic illness, is moving toward generative UI, an interface that reshapes itself per condition. Anthropic's case study on Juno gives two examples: a period-tracking section for endometriosis, and live blood pressure tied to energy for POTS. The reasoning is that a generalist app can only stretch so far. Co-founder and CEO Marshall Gould put it this way: "The more that you do, the less useful the app becomes." The case study describes this as a direction Juno is heading in, not as a finished feature.